**MCPJam: Testing MCP Servers from Claude**

MCPJam is a connector in the Claude marketplace that links Claude to a user's MCPJam projects. Its purpose is to help people test and improve MCP servers, the programs that expose tools through the Model Context Protocol. The marketplace listing summarizes it in one line: "Test MCP servers, manage evaluation suites, and investigate test results from Claude."

The work that the connector supports runs from inspection to diagnosis. Claude can browse the servers saved in an MCPJam project and inspect the tools that each one offers. It can create and manage evaluation suites, the sets of test cases used to check a server, and it can launch evaluation runs. When a test fails, Claude can investigate the failure through the results and traces.

Two things must be in place before any of this works. The user needs an MCPJam account, and that account needs access to a project.

The connector's reach has a stated boundary. It works with hosted project resources, and it does not launch local stdio servers on the user's computer. A stdio server is one that runs as a local process and communicates over standard input and output. A developer who keeps such a server on a laptop should not expect the MCPJam connector to start it there.